"Building effective human-agent teams," an Anthropic article, says humans often work in the same threads as agents but hold the roles only humans can hold, so that human judgment is applied to the most important decisions. It warns that without clear roles, people end up running fleets of personal AIs on the side, duplicating work and fracturing the team's context. Metrics tracking is its example: a multiplayer agent, meaning an AI model that works with many humans at once, can do the job once and let everyone see the same numbers.